An agent loop that sends tool output back to the Claude Messages API doesn't earn a fresh allowance of advisor consultations with each request. Take a cap of three on the beta advisor tool: the executor model consults its advisor once, your code replies with only `tool_result` blocks, and two consultations remain. Resuming after `pause_turn` carries the count forward in the same way. This is the per-turn accounting of `max_uses`, which becomes per-request when a turn is resumed with a resumption token from the Resumable Messages beta.